**Sequence of a declined refund: ticket-deflector, step by step**

The file `deny-refund-request.md` is a reference example for ticket-deflector, a skill in Anthropic's Small Business plugin. It follows an invented out-of-policy refund request, starting when the business owner forwards the customer's email. The numbered steps after that run as follows.

- **Step 2, PayPal lookup.** The matching transaction is found. In the sample it is USD 329.00, fourteen months old, completed and never refunded.
- **Step 3, HubSpot lookup.** The customer's contact record supplies her lifecycle stage, order count and notes.
- **Step 4, policy check.** Described as "the step that decides this reply," this means reading the refund policy and the relevant help-centre article before writing. The sample purchase is past the 60-day window, but a manufacturer warranty claim, filed by the business, costs the customer nothing.
- **Step 5, draft reply.** The draft is presented to the owner for review.
- **Step 6, owner review.** The owner approves sending.
- **Step 7, refund approval prompt.** This step is skipped because no refund is being issued. The instruction reads: "Never show a refund confirmation for a declined request; it invites an accidental yes."
- **Step 8, send and log.** The reply goes out through Gmail, and a note is added to the HubSpot contact. The note opens with "Ticket Deflector" and the date, then lists the transaction and amount, the decline and its reason, the alternative offered, what the customer still has to send, and the commitment the owner made.
- **Step 9, report.** The owner receives one line confirming that the reply was sent, that the refund was declined and why, which alternative was offered, and that the note was logged.